A November total for a claude.ai project or cost code that was fetched in December can differ when it's fetched again. Rows that sum correctly don't rule this out, and no set date declares the month final. The way to detect a change is to store every monthly report and check a later request for the same month against it. This applies to the Usage and Cost Analytics API's beta reports by project and project tag, available to Claude Enterprise organizations with access to project tags.